A single result can mix licensed market data with material from a public filing, which leaves the question of whether the client can identify the data that a restriction covers. The Financial Services Interest Group (FSIG) in the Model Context Protocol (MCP) community uses that scenario as a discussion example. The topic it illustrates is named data handling, and it is not a predefined deliverable.